When a launch review in Anthropic's claude-for-legal product-legal plugin cites a rule, an effective date or an enforcement posture, it should flag that the law may have shifted. The prescribed wording is "This area moves — verify at [source]. See `references/currency-watch.md`." That instruction comes from the file it points to, the Product Legal Currency Watch, which also asks that any change to one of its entries be matched by a new last-verified date at its top.